# QA sign-off sheet for a Sign in with Claude integration

Use this sheet between finishing the sign-in code and opening the OAuth app to the public. Sign in with Claude is a beta service and might not be suitable for production use.

## Part A: Functional test

Sign in with an account on the app's test user list, the only accounts allowed while the app is in testing.

- [ ] Claude's approval page shows the app's name.
- [ ] The token response contains an `id_token`.

## Part B: Which publishing path applies

Publishing sends the app to Anthropic for review, and approval lets any Claude user sign in. Check the special rules first if any line is true.

- [ ] The app also offers Linked billing.
- [ ] Sign-in is meant only for the organization's members.
- [ ] Anthropic invoices the organization.
- [ ] The default workspace is in the EU.

## Part C: Console readiness

- [ ] If the app is a confidential client (one with a back end), client authentication is configured. A public client has none to set up.
- [ ] The person publishing is in the organization's default workspace, since the Claude Console can't send a review from any other.

## Part D: After submission

- [ ] The status reads **In review**, or Anthropic approved the app at once.
- [ ] Test users can still sign in.
- [ ] The publisher is watching their inbox, where Anthropic usually sends the result.
- [ ] The team knows both outcomes: **Active** admits any Claude user, and **Not approved** admits only test users until you ask Anthropic support for another review and the app is approved.